To fetch your organization's federation rules from a shell, start with an OAuth access token scoped to `org:admin`, from `ant auth login --scope org:admin` or a workload identity federation rule. An Admin API key will not work. Store the token in the variable that the `Authorization: Bearer` header reads, then run:

```bash
curl https://api.anthropic.com/v1/organizations/federation_rules \
    -H 'anthropic-version: 2026-10-21' \
    -H "Authorization: Bearer $ANTHROPIC_API_KEY"
```

This command calls the Claude API's List Federation Rules endpoint.